**We run Claude Code on Bedrock. As far as I know, the cross-region inference profile just follows `AWS_REGION`, so the only way to get a different one is to change our region. Right?**

You no longer have to change `AWS_REGION` for that. On August 7, 2026, Claude Code 2.1.224 added an environment variable for Bedrock named `ANTHROPIC_BEDROCK_REGION_PREFIX`. Its purpose is to make Claude Code prefer a specific cross-region inference profile over the one derived from `AWS_REGION`.

The two variables therefore play different parts: `AWS_REGION` yields the derived profile, and `ANTHROPIC_BEDROCK_REGION_PREFIX` states your preference for another one. Since the variable arrived in 2.1.224, check each install with `claude --version` before relying on it.